**Why arbitrary submissions are blocked from the MCP Registry**

Arbitrary spam submissions are prevented from reaching the MCP Registry (in preview) because each publisher first has to prove control of the namespace under which its Model Context Protocol (MCP) server is named. Three kinds of challenge serve as proof: GitHub, DNS and HTTP. Only the legitimate owner of a GitHub account or domain can publish under the matching namespace, so a name like `com.example/server` traces back to a verified domain. This mandatory ownership check is called namespace authentication.